The funding-digest skill in the partner-built S&P Global plugin (GitHub repository anthropics/financial-services) outputs one PowerPoint slide about recent funding rounds. The slide carries key takeaways, valuation data and Capital IQ deal links. Every deal on it links back to its own profile in S&P Global's Capital IQ, which allows a quick drill-down from the summary.